**Getting a 404 when I set an installation setting on a plugin one of my colleagues owns. The ID is definitely correct. What's going on?**

Ownership explains it. In the Plugins API for Claude Enterprise organizations, installation settings belong to organization-owned Plugins. A member-owned Plugin, such as your colleague's, has shares instead of installation settings, so `POST /v1/organizations/plugins/{plugin_id}/installation_settings/{target}` returns 404 for it even with a valid `plugin_` ID. Switching the target between `organization` and an RBAC Group won't help, because a member-owned Plugin has no installation setting to write for either one. Call Set Plugin Installation Setting only with Plugins that the organization owns.